Once a Claude Agent SDK response stream has ended, an app can still restore files to a saved checkpoint UUID, but it needs an open connection to do so. It gets one by resuming the earlier session and sending `""` as the prompt. The resumed options must turn on file checkpointing again. Then, within the loop that reads the responses, the app passes the UUID to `rewindFiles()` (TypeScript) or `rewind_files()` (Python).